Rafael's company leaves isolation to each server's owner, so its Claude Desktop policy has `*` in `allowedEgressHosts` and leaves `allowedWorkspaceFolders` unset. He'd like a warning when a server's own protection fails to run.

A policy with that combination has no sandbox. In this case, Claude Desktop 4.16336.0 or later reports a sandbox that the SSH host's Claude Code managed settings turn on but that isn't running, so Rafael gets the warning without adding a sandbox to his policy.

How the configuration arrives matters. Claude Desktop skips this check on a locally configured device, meaning one where neither device management, the Enterprise Admin Console, nor a bootstrap server delivers the configuration. A profile that holds only app-behavior keys doesn't count as delivering it. After a report, the session continues and shell commands run outside the sandbox.